# Troubleshooting: Claude Code uses an unexpected AWS region on Amazon Bedrock

**Symptom.** Claude Code is working in a different region from the one you intended, often `us-east-1`.

**First check.** Run `/status`. It displays the resolved region, and when that region came from your AWS config files or from the default fallback, it names the origin too.

**How the region is chosen.** Claude Code takes the first usable value from this list:

1. `AWS_REGION`
2. `AWS_DEFAULT_REGION`
3. the `region` on your active AWS profile, read from the shared credentials file first and then the shared config file, which matches AWS SDK precedence
4. `us-east-1`

**Likely causes**

* *A higher entry wins.* A leftover `AWS_REGION` or `AWS_DEFAULT_REGION` in your shell outranks the profile. Unset it or correct it.
* *The value is malformed.* Anything not shaped like a region name, for instance a value with a slash, dot, or space, counts as unset, and Claude Code moves on to the next entry. A URL pasted into `AWS_REGION` is skipped for this reason.
* *The wrong profile is active.* Claude Code uses the profile named in `AWS_PROFILE`, and `default` when that variable is not set.
* *Both AWS files set a region.* The credentials file is read before the config file, so editing only the config file may change nothing.
* *The files live elsewhere.* Point to non-default paths with `AWS_SHARED_CREDENTIALS_FILE` or `AWS_CONFIG_FILE`.

**Direct fix.** Set the top entry, which overrides the profile's region:

```bash
export AWS_REGION=us-west-2
```

Start Claude Code from that shell and confirm the result with `/status`.